The Activity Feed of the Claude Compliance API writes no record in three situations. First, the organization's retention policy deletes a chat, project or published artifact, and no `claude_chat_deleted`, `claude_project_deleted` or `claude_published_artifact_deleted` appears. Second, a session is deleted because a user deleted a scheduled task, and no `ccr_session_deleted` appears. Third, Anthropic changes the default of a setting. The absence of a `*_deleted` activity is therefore not evidence that the content still exists.